**Is the combined chat and Cowork version of Claude still in beta for enterprise customers?**

No. Anthropic's Claude changelog announced that Unified Claude is now generally available for Claude Enterprise organizations, following a public beta. Unified Claude is the name for one experience that covers both chat and Cowork, so members of an organization work in a single place instead of treating the two as separate modes. The changelog entry lists the product as Claude, the account type as Enterprise, and the department as IT and admins. General availability does not mean that every Enterprise organization moves over, though: those with zero data retention for Claude Code, HIPAA, or customer-managed keys stay on their current setup.